**`/mcp` and `--debug` for a silent Claude Code channel**

`/mcp`, run inside a Claude Code session, reports server status. Use it when `curl` to a webhook channel (a research preview MCP server that pushes events into the session) succeeds but nothing reaches Claude. A `failed` status usually points to a dependency or import error in the server file. For the stderr trace, restart with `--debug`:

```bash
claude --debug --dangerously-load-development-channels server:webhook
```

Then read the debug log at `~/.claude/debug/<session-id>.txt`.